**Q: How does sign-in work for Maven Bio in Claude, and can it change any data?**

According to Maven Bio's Claude marketplace listing, users sign in with OAuth 2.1 against their existing Maven Bio identity, so access rests on an identity that the user already has with Maven Bio. As for changing data, the listing says that the Maven Bio MCP server enforces read-only access, which rules out writes. The listing names two further controls on that server: it authenticates every call, and it enforces response limits. These are the listing's own statements about how the server operates.